Scores alone do not complete the write-up of a preserved-thinking eval on the Claude API. Beside the scores for the original harness, the unfixed harness under `drop_block` and the fixed harness under `drop_block`, the write-up shows token usage and two counts of dropped reasoning, and it repeats that layout for every traffic class. `drop_block` makes the API discard `thinking` blocks invalidated by a history edit on models such as Claude Mythos 5.2 instead of failing the request. This side-by-side layout is the reporting step of the three-arm protocol.